The local variable `result` in the Go confirmation pattern for Claude Managed Agents holds the answer to a paused tool call. It begins as the deny constant and switches to the allow constant only when the approval check returns true, so the pattern is deny by default. Both constants come from the beta part of the Anthropic Go SDK, while `approve` is a function that you write and `current` is the paused event.

```go
result := anthropic.BetaManagedAgentsUserToolConfirmationEventParamsResultDeny
if approve(current) {
    result = anthropic.BetaManagedAgentsUserToolConfirmationEventParamsResultAllow
}
```